HMAC signing authenticates webhook deliveries in the Model Context Protocol (MCP) Events extension, defined by SEP-3415 (status Final, created 2026-10-05). Application code checks the signature only after the request has been routed. HMAC therefore does not help when the callback URL sits behind infrastructure that wants transport-level authentication before routing: an API gateway that demands `Authorization: Bearer`, a cloud endpoint that needs a platform-issued identity token, or an mTLS-only mesh. Those deployments point the callback at a forward proxy that the tenant controls. It gives the MCP server a public endpoint, terminates HMAC, and re-authenticates to downstream services in whatever way the internal network requires.